Omar volunteers as a newsletter editor for a nonprofit. He tries to bring Claude into the editorial Slack channel and gets this message back: "You don't have permission to invite people to this channel".

He is adding Claude so the channel can use Claude Tag, which is Claude working in a Slack workspace and which only works in channels Claude has been added to. The message means the channel or the workspace limits who can add people. Omar has two ways forward.

1. In Slack, open **Channel details** → **Agents & apps**, select **Add**, and pick **Claude**. Some Slack versions label that area **Integrations** instead.
2. Ask someone who can add people to the channel to add Claude.

Once Claude is in the channel, Omar can mention `@Claude` with an editing task.